Say you want an RSA key instead of AES for Claude's customer-managed encryption keys (CMEK) on Azure Key Vault. The key still gets only the wrap and unwrap operations, plus the tag containing your lowercase Anthropic organization ID with no `org_` prefix. Only the type and size differ from the AES form (`--kty oct-HSM --size 256`): `--kty RSA --size 3072` works in any vault, while `--kty RSA-HSM --size 3072` needs Premium. The Bash command is `az keyvault key create`:

```bash
az keyvault key create \
  --vault-name <your-vault-name> \
  --name <your-key-name> \
  --kty RSA --size 3072 \
  --ops wrapKey unwrapKey \
  --tags anthropic-org-<ORGANIZATION_UUID>=true
```